**Mythos 5, 5.1, 5.2: which version can compact asynchronously where?**

For background compaction (beta), in which the summary request runs while the conversation continues, the Mythos versions are listed as follows:

- **Claude API, Claude Models on Google Cloud (Google managed), Microsoft Foundry (hosted on Anthropic):** Claude Mythos 5.2, Mythos 5.1 and Mythos 5.
- **Amazon Bedrock:** Mythos 5.1 and Mythos 5 only.
- **Amazon Bedrock (bedrock-runtime):** Mythos 5.2 and Mythos 5.1 only.
- **Claude Platform on AWS, Microsoft Foundry (hosted on Azure):** no Mythos model.

Of the three versions, Mythos 5.1 is the one that both Bedrock lists share. Mythos 5.2 is missing from Amazon Bedrock, and Mythos 5 is missing from bedrock-runtime.